Converting an ordinary Python batch script to one that allows 300,000 output tokens involves four edits: import the types from their beta modules, call `client.beta.messages.batches.create` instead of `client.messages.batches.create`, pass the header in `betas`, and raise `max_tokens`. The result uses extended output (beta) on the Message Batches API. Claude Opus 5.5 fits; Claude Opus 5.6 and Claude Sonnet 5.6 would fail above 128,000 tokens.

```python
from anthropic.types.beta.message_create_params import MessageCreateParamsNonStreaming
from anthropic.types.beta.messages.batch_create_params import Request

client = anthropic.Anthropic()

request = Request(
    custom_id="inventory-app-scaffold",
    params=MessageCreateParamsNonStreaming(
        model="claude-opus-5-5",
        max_tokens=300_000,
        messages=[{"role": "user", "content": "Generate a code scaffold for an inventory app."}],
    ),
)

message_batch = client.beta.messages.batches.create(
    betas=["output-300k-2026-03-24"],
    requests=[request],
)
```